An iPhone user who wants another Claude model or a different effort level (how much thinking goes into a reply) makes both changes from one list. For a model, tap its entry, or use "More models" to see the rest. For effort, tap "Effort" and pick a level, keeping in mind that not every model offers levels. The list opens from the model name in the message box, and when that name is hidden, a tap on the message box comes first.